**Q: Strange one: I cleaned the unsupported parameters out of my own code, yet calls to Claude Sonnet 5.6 through our LLM gateway still get rejected. Where would you look?**

Look at the gateway's version. Some frameworks and gateways adapt each request according to the model ID. If yours does, it needs a release that recognizes the Claude Sonnet 5.6 ID (`claude-sonnet-5-6` on the Claude API). An older release might send settings that Claude Sonnet 5.6 rejects, even though your own code no longer includes them. Settings that can return a 400 error on this model include `temperature`, `top_p`, `top_k`, thinking budgets and forced tool use. Upgrade to a release that knows the new ID, then try again.